A help desk technician named Owen gets several tickets in one morning. Staff on current builds say they can't move their Claude mockups into Gamma, even though the Gamma connector is set up for them.

Claude Desktop on third-party (3P) 20.10192.0 or later lets users send a design to another app through **Export** and **Send to**, but two organization-level conditions block it. The first is an administrator turning off connectors for artifacts with this key:

```json
{
  "artifactsConnectorsEnabled": false
}
```

The second is the organization being HIPAA-ready, which applies to organizations on the Enterprise Admin Console. Owen should check whether the key is `false` in the organization's settings and, if the organization uses the Enterprise Admin Console, whether it is HIPAA-ready. When either holds, users can't send designs to another app.